Looking up the attendee of an event in Zoom Scheduler has a dedicated granular OAuth scope, `scheduler:read:scheduled_event_attendee`. Getting, patching and deleting events use `scheduler:read:scheduled_event`, `scheduler:update:scheduled_event` and `scheduler:delete:scheduled_event` respectively, and listing them uses the plural form `scheduler:read:list_scheduled_events`. An `:admin` version accompanies every one. These five mappings form the "scheduled events" table in `granular-scopes.md`, part of the Zoom plugin for Claude.